A refused `helm upgrade` on the sandboxes chart of self-hosted Claude Managed Agents on Kubernetes can come from one missing line in `cma-values.yaml`. The server chart has the same requirement, so the line should already be in `cma-server-values.yaml`, where it carries the version that your images are tagged with. Copy it across unchanged when you prepare the sandboxes' values. Its key is `release`, as in `release: 1.2.3`.